**Q: Why are there two cost type enums in the Analytics API, and what's the difference?**

They differ by one value. The Claude platform's beta organization Analytics API defines them as follows:

```
BetaAnalyticsCostType = "code_execution" or "tokens" or "web_search"
BetaAnalyticsGroupedCostType = "code_execution" or "session_usage" or "tokens" or "web_search"
```

`BetaAnalyticsCostType` has three possible values: `"code_execution"`, `"tokens"` and `"web_search"`. `BetaAnalyticsGroupedCostType` includes all three of those and adds a fourth, `"session_usage"`. Code written to handle only the three values of the plain cost type will therefore miss `"session_usage"` when it reads a grouped cost type, because that string belongs to the grouped enum alone.